Connectors and Skills are features supported by Claude for M365, the set of Claude-powered add-ins for Excel, PowerPoint, Word, and Outlook. Together they extend Claude with external context and with reusable task recipes. They are among the features that span the Microsoft 365 apps, along with shared conversation state and Dictation, which is the option to speak prompts.